Putting a search team and a support team in different workspaces of one project does not separate their access to Claude Models on Google Cloud (Anthropic managed). Whatever role either team receives reaches both workspaces, along with any other workspace the project contains. The reason is that IAM roles, such as `roles/claude.user`, are granted on the Google Cloud project. To keep the two teams' access apart, give the search team its own Google Cloud project and the support team another.